**Questions and answers about the browser-use-demo quickstart**

*What do I need before running Anthropic's Browser Automation Demo with Claude?*
Docker, Docker Compose and an Anthropic API key are required. Setup takes three commands, after which you add `ANTHROPIC_API_KEY` to the `.env` file:

```bash
git clone https://github.com/anthropics/claude-quickstarts.git
cd claude-quickstarts/browser-use-demo
cp .env.example .env
```

*Why does a Google search stall?*
The demo's README notes that the current Playwright implementation hits CAPTCHAs when searching Google.com. Its recommendation is to name the website in the prompt, for example by telling Claude to navigate to Anthropic.com and search for something there.

*Is browser automation riskier than a chat interface?*
The README describes its risks as distinct from those of standard API features or chat interfaces, and as heightened when the tool interacts with the internet. Precautions it suggests include an isolated virtual machine or container with minimal privileges, keeping sensitive data such as account logins away from the model, and an allowlist of domains to reduce exposure to malicious content.

*Does the demo control a whole desktop?*
No. It is a deliberately minimal, containerized reference focused on browser-only (DOM) automation in Docker. The Computer Use Best Practices quickstart is the one that runs a full GUI agent, with screenshot-and-click plus a Playwright browser tool, natively on macOS. It pairs with Anthropic's computer-use best-practices guide.

*Where are production-readiness patterns shown?*
The README points to that same Computer Use Best Practices quickstart. Its patterns for more reliable and cost-effective computer- and browser-use agents are trajectory recording, a sandboxed shell, batched tool calls, server-side compaction, prompt caching, image sizing and pruning, and explicit tool definitions.